A paralegal wants to open the company's register of AI tools in a text editor and understand what each entry holds before copying details into a report.

The `/ai-inventory` skill of the ai-governance-legal plugin (anthropics/claude-for-legal) keeps its EU AI Act inventory as YAML. Each record sits under `systems:` and has sixteen fields: `id`, `name`, `owner`, `description`, `status`, `eu_nexus`, `role`, `role_basis`, `tier`, `tier_basis`, `obligations_assessed`, `obligations_note`, `next_review`, `review_trigger`, `created` and `updated`. The skill's sample record opens like this:

```yaml
systems:
  - id: sys-001
    name: "Resume screening tool"
    owner: "HR / Jamie"
    description: "Filters inbound CVs against job criteria"
    status: in_production
    eu_nexus: true
```

The `role_basis` and `tier_basis` fields hold the one-sentence reason for each classification, and `next_review` with `review_trigger` records when the system is looked at again.